**Hooks in the Claude Agent SDK for Python**

A hook in the Claude Agent SDK for Python is a Python function that gets invoked at specific points of the Claude agent loop. The caller is the Claude Code application, not Claude the model. This separates hooks from custom tools, which are functions offered to Claude for Claude to invoke as needed. Hooks can provide deterministic processing and automated feedback for Claude. They are enabled by `ClaudeSDKClient`, the SDK's client for bidirectional, interactive conversations, unlike the `query()` function.